Before adding anything to the team's tooling, an engineering manager wants an inventory. He has been asked to approve a code quality add-on for Claude Code and needs to know exactly what comes in the package.

The Codacy plugin for Claude Code includes six skills:

- `codacy-analysis-cli` runs local static analysis.
- `codacy-cloud-cli` queries Codacy Cloud.
- `codacy-code-review` adds Codacy data to pull request reviews.
- `configure-codacy` tailors the Codacy configuration to a project.
- `configure-codacy-cloud` tunes an existing Codacy Cloud repository's configuration without local analysis.
- `setup-coverage` sets up test coverage reporting and its upload to Codacy.

For his review, the six sort into simple groups. Two skills wrap Codacy command-line tools, one supports reviews, two handle configuration, and one deals with test coverage. The Claude marketplace listing for the plugin shows these under "What's included".